Where a cloud Cowork session begins decides which settings shape the content of its OpenTelemetry events on Team and Enterprise plans. Started on the web or in the mobile app, it follows the organization-wide **Content capture** checkboxes and nothing else. Started from Claude Desktop, it follows those checkboxes too, and adds the device's `otlpContentCapture` key when the app sends that key's list at session start. Without the list, a Desktop-started cloud session is governed by the checkboxes only.